Your organization role is user, and you need a key for calling Claude. On the Claude Console's API keys page, click **Create key**, choose **Somewhere else** in case other connection options show up first, and point **Scope** at the right workspace. The right one is a workspace where your role permits workspace-scoped personal keys and legacy workspace keys. Three roles qualify for creating these Developer API keys: Workspace Developer, Workspace Limited Developer, and Workspace Admin.